### Moving a Messages API prototype onto Managed Agents

*Our prototype leans on the API rerunning refused prompts on a second model. We plan to port it to Managed Agents next sprint, and I assumed that behavior comes along. Right?*

It doesn't. Server-side fallback, the feature that retries a refused request on another model within one call, is not available in Managed Agents. Only the Messages API offers it, and there it is a beta limited to select models. Two platforms carry it: the Claude API and Claude Models on Google Cloud (Anthropic managed), both with beta status.

After the port, your Managed Agents code has to handle the refused turn itself. If automatic retry matters more than the move, keep that flow on the Messages API with the `server-side-fallback-2026-07-01` beta and the `fallbacks` field.